Four people have to sign the agreement on Marcus's desk, and the finance director insists on going last. Marcus coordinates vendor paperwork for a furniture importer. He needs to decide who signs when, where each signature goes, and how to check the completed file afterwards.

These tasks belong to `esign-proposals-and-documents`, a component of the Proposal & eSign Proposals plugin that Automations.app offers in the Claude marketplace. Its listed job has four parts. It prepares proposals, contracts and documents for e-sign, meaning electronic signature. It plans signer order and signature fields, which addresses the finance director's place in the sequence. It reviews signed PDF evidence, which applies once the signed file is back with Marcus. It also identifies eIDAS questions; the plugin's description says it identifies when eIDAS requirements need a closer look.